**Which reports can Claude pull from Tines 3B?**

Through the Tines 3B connector, Claude can pull usage and dependency reports from your 3B tenant. The reporting tools named in the connector's Claude marketplace listing include these four:

- `get_ai_report`
- `get_billable_usage_report`
- `get_connectors_report`
- `get_dependencies_report`

Reporting is grouped with administration among the connector's key capabilities, alongside managing users, roles, and service accounts. Because you sign in with your own 3B account over OAuth, Claude requests these reports with your permissions.